Somewhere in the workspace settings, a developer at a music-licensing search company expects to find a field for swapping one record label for another. The first label's contract ended, and its workspace is already configured.

Claude Platform offers no such swap. Under Enterprise Frontier Safeguards (EFS), a beta feature, a company that serves its own customers can link a workspace to one customer through that customer's user profile, the Anthropic-approved profile created when the customer was onboarded. Once made, the link can't be changed or removed.

Handing the old workspace and user profile to the second label would route the second label's safety data into the first label's bucket, under the first label's key. The second label needs its own onboarding, its own approved user profile and a newly created workspace linked to it.